**What happens when you dodge a question in Claude's example debate simulator**

Avoiding a question draws harder pressure from the opponent, while a strong point gets acknowledged. Dodged questions are also tracked on a dashboard alongside strong arguments and weak responses, and Claude assesses each answer live for logic, evidence and rhetoric. In the Debate Practice Simulator artifact from Claude Academy's debate practice example, these features make up the Practice Interface.